**Why a Claude Fable 5.1 agent sometimes makes one tool call per turn**

A parallel tool call is one of several tool requests that a model places in a single response, so that the application can run them all and return the results together. Claude Fable 5.1 usually does this as expected. Given a request that names several things to fetch, it asks for them in parallel.

The behavior can change when nobody lists the items. In coding and computer-use loops, the next steps often follow from the task itself without being explicitly requested. Custom coding agents, bash-and-editor harnesses and computer use all fit this pattern. In these settings Claude Fable 5.1 might send independent calls one at a time, a single call in each turn, even though none of them waits on another's output.

Answer quality does not suffer from this. The cost is efficiency: every additional turn spends tokens, adds a round trip to the Claude API, and lengthens the wall-clock time of the task.

One sentence placed at the end of the current request addresses the behavior:

```text
First privately list what you need next; then request every item that doesn't depend on another's result in this one response.
```

The sentence has two parts. The first has the model take stock of what it needs, and the second tells it to ask for all the independent items in the same response. Calls that need an earlier result fall outside the instruction, because it covers only items that do not depend on one another.